**Q: My sixth graders describe their measurement results in words, like "it went up a lot." I figured that's acceptable in a `k12-lesson-plan-creation` science lesson as long as the trend is correct. Is it?**

Not when the data is quantitative. The science reference for Anthropic's skill lists quantitative reasoning among the non-negotiables for grades 6–8 and says it "is not optional." If the data is quantitative, students must use numbers, not just qualitative descriptions, both in their claims and in their Claim-Evidence-Reasoning (CER) writing. A phrase like "it went up a lot" is a qualitative description, so a student working from measurements would need to put numbers in the claim.